**Q: I'd love for Claude to actually look at how my Word pages are laid out, not only read the text. How does the docx skill in the resume-generator demo handle that?**

It turns the pages into images. For visual analysis, the docx skill in the resume-generator demo of the anthropics/claude-agent-sdk-demos repository uses a two-step process, going from .docx to PDF and then from PDF to JPEG:

```bash
soffice --headless --convert-to pdf document.docx
pdftoppm -jpeg -r 150 document.pdf page
```

The first command makes the PDF. The second creates image files such as `page-1.jpg` and `page-2.jpg`. The skill lists LibreOffice as its dependency for the PDF conversion and Poppler for `pdftoppm`.